**Personal data in Anthropic's training material**

Anthropic's training material, the content gathered to develop and train AI models such as Claude, is not collected in search of information about particular individuals. Some of it will nevertheless contain personal data incidentally. Examples of what can appear this way include names, contact information, and details about a person's work or biography. Anthropic explains this in its guidance on privacy rights requests for consumer products such as Claude Free, Pro and Max.